Jonas works at a media company that reaches Claude through Google Cloud. He has the `gcloud` command-line tool on his laptop and is hunting for an Anthropic API key so he can register the team's trace collector.

He doesn't need one for this call. On Google Cloud (Anthropic managed), creating a telemetry destination, an OpenTelemetry endpoint for the organization, authenticates with a Google access token passed as a Bearer token:

```bash
curl https://claude.googleapis.com/v1/projects/$ANTHROPIC_GOOGLE_CLOUD_PROJECT/locations/global/claudeOrganization/invoke/v1/organizations/telemetry_destinations \
    -H 'Content-Type: application/json' \
    -H 'anthropic-version: 2026-10-21' \
    -H "Authorization: Bearer $(gcloud auth application-default print-access-token)" \
    -d '{"endpoint_url": "https://gateway.example.com", "workspaces": {"type": "all"}}'
```

The shell runs `gcloud auth application-default print-access-token` and places its output in the `Authorization` header, where the direct Claude API request would put `$ANTHROPIC_API_KEY`.